Marcus runs IT for a logistics firm. He has an API key stored in an environment variable and a shell script meant to let Claude's sessions read the carrier's tracking site, but he is unsure which header should hold the key.

The call he needs is Create Bundle Domain, a beta Claude Tag endpoint of the Claude API that adds an allow or block network rule to a Bundle. Anthropic's example authenticates by sending the API key as a bearer token in the `Authorization` header:

```bash
-H "Authorization: Bearer $ANTHROPIC_API_KEY"
```

The double quotes let the shell substitute the key's value. Marcus adds this line to his curl POST to `https://api.anthropic.com/v1/organizations/claude_tag/bundles/$BUNDLE_ID/domains`. If he receives HTTP 403, he reads `error.details.error_code`, where the possible values include `api_key_scope_missing` and `organization_level_scoped_api_key_required`.